All that a product-review sentiment scorer does is count tokens, send text to Claude, and read the reply. An older component of it speaks the OpenAI chat format. The engineer setting up its sign-in sees no reason for it to be able to touch the workspace's stored documents.

The fitting option in Workload Identity Federation is the `workspace:inference` scope. A federation rule converts an identity provider's JWT into a short-lived Anthropic token, and setting the rule's `oauth_scope` to `workspace:inference` limits that token to the inference endpoints in the rule's workspace: Messages (including streaming and token counting), Models, and the OpenAI-compatible chat endpoint. Both components are covered.

This scope is meant for workloads that only call Claude and never manage Files, Skills, or other resources. If the scorer later tries such a call, the Claude API returns HTTP 403.